Commuters text a ferry-timetable bot, and its developer includes the last three messages with every new one as a safety overlap, expecting the server to ignore whatever it has already seen. Some requests now fail.

The bot uses message threads on the Claude API (beta, header `message-threads-2026-08-12`). A thread stores the conversation, and a request with `"thread": {"type": "continue", "previous_message_id": "<previous id>"}` adds to it. The API makes no comparison between incoming messages and stored ones, so nothing gets filtered. A repeated message can end up in the conversation twice, or the request can return an error. Opening a continue request with the previous response is one case that errors.

Track which messages arrived after the latest response and put only those in `messages`. The full local history belongs in create requests, such as a replay after a `thread_not_found` 404.